**I've got a link to a PDF and a question about it. How do the two fit into one Claude message, and what comes back?**

Both go in the user message's `content` list as separate blocks: a `document` block with a URL source, then a `text` block holding the question. With the Python SDK, on a platform that supports URL sources:

```python
client = anthropic.Anthropic()
message = client.messages.create(
    model="claude-opus-5-6",
    max_tokens=1024,
    messages=[
        {
            "role": "user",
            "content": [
                {"type": "document", "source": {"type": "url", "url": "<pdf url>"}},
                {"type": "text", "text": "Summarize the conclusions."},
            ],
        }
    ],
)
print(message.content)
```

Claude's answer arrives as text blocks in the response's `content`. The `usage` object reports token consumption as `input_tokens` and `output_tokens`.